**True or false? Five claims about the Anthropic SDKs**

**1. "The Rust SDK repository has no sample programs."**
False. All eight Anthropic SDK repositories ship an `examples/` directory of runnable programs, and Rust is counted among them together with Python, TypeScript, Java, Go, Ruby, C# and PHP.

**2. "Every one of those directories includes refusal-fallback examples."**
False. Seven of them do. The refusal-fallback / `fallbacks` programs, which cover falling back after a refusal, are absent from the Rust repository only.

**3. "Refusal fallback on the Claude API is purely client code."**
False. A server-side form exists, and its parameter is named `fallbacks`. The example programs in the seven non-Rust repositories demonstrate it.

**4. "Any interpreter that ran a 0.x release of the Anthropic Python SDK can be assumed to suit 1.x."**
False. Version 1.x comes with a new minimum Python version. Read the figure at `https://github.com/anthropics/anthropic-sdk-python/blob/main/MIGRATION.md` and compare it with the interpreter that your project uses.

**5. "The claude-api skill's bundled upgrade file gives way when the SDK repository's guide says something different."**
True. The skill includes `{lang}/claude-api/sdk-upgrade.md` as the executable form of an SDK upgrade guide. In a conflict between the two, the guide in the repository wins. For a Python project moving from 0.x to 1.x, that means `MIGRATION.md` decides.